**I archived a thread in my multiagent session and looked at `agent` in the response, but I can't find the list of other agents. Where did it go?**

The thread object doesn't carry it. In the Claude API's beta Managed Agents sessions, a session thread's `agent` with `type: "agent"` is the resolved definition for that single thread, snapshotted at thread creation. The multiagent roster is not repeated there, so read it from the session instead, at `Session.agent`.

On the thread's `agent` you get `id`, `version`, `name`, `description`, `model`, `system`, `tools`, `skills`, `mcp_servers` and `execution_identity`. Both `description` and `system` can be null, `version` is an int32 number, and each entry in `mcp_servers` has `type: "url"`, a `name` and a `url`.